An online bookstore's lead agent can edit the catalog through an MCP server. The developer wants the helper that writes blurbs kept away from those editing tools, and a prompt saying "do not edit" is the current workaround.

Claude Managed Agents (beta) limits access through definitions: declare only the servers each saved agent needs. Inline agents, unsaved ones defined on the fly, can't be limited this way, since they use the lead's servers. To allow only listed agents, disable `inline_agents` under both `subagents` and `workflows`, with at least one agent listed in each:

```json
{
  "multiagent": {
    "type": "multiagent_20261001",
    "subagents": {
      "type": "enabled",
      "inline_agents": { "type": "disabled" },
      "predefined_agents": ["agent_01J8XkN5uT3vHpLqRfWdY2"]
    },
    "workflows": {
      "type": "enabled",
      "inline_agents": { "type": "disabled" },
      "predefined_agents": ["agent_01J8XkN5uT3vHpLqRfWdY2"]
    }
  }
}
```

Amazon Bedrock doesn't offer the `multiagent_20261001` type.